**I passed 09:30 to 17:45 to `user_usage_report` with no bucketing. Do the totals cover exactly those minutes?**

They don't. When you omit `bucket_width`, the time-bucket parameter of the legacy Claude Enterprise endpoint `GET /v1/organizations/analytics/user_usage_report`, each row aggregates the whole requested range with `starting_at` and `ending_at` each rounded down to the hour. Your request therefore covers 09:00 up to 17:00, with the end exclusive.

```
GET /v1/organizations/analytics/user_usage_report?starting_at=2026-03-02T09:30:00Z&ending_at=2026-03-02T17:45:00Z
```

To have an unbucketed total match the range you typed, use boundaries that fall on the hour, such as `09:00:00Z` and `18:00:00Z`.